A team lead has one JavaScript engineer, one Python engineer and one C++ engineer, and each wants working code to start from for receiving live meeting media. The technology is Zoom Realtime Media Streams (RTMS), and the `zoom-rtms` skill in the partner-built Zoom plugin lists five official GitHub repositories for it:

| Repository | Contents |
|---|---|
| `zoom/rtms` | Main SDK repository |
| `zoom/rtms-samples` | RTMSManager, boilerplates, AI samples |
| `zoom/rtms-quickstart-js` | JavaScript SDK quickstart |
| `zoom/rtms-quickstart-py` | Python SDK quickstart |
| `zoom/rtms-sdk-cpp` | C++ SDK |

The lead can send the JavaScript engineer to `zoom/rtms-quickstart-js`, the Python engineer to `zoom/rtms-quickstart-py` and the C++ engineer to `zoom/rtms-sdk-cpp`. For boilerplates or AI samples, any of them can open `zoom/rtms-samples` at https://github.com/zoom/rtms-samples, and the main SDK is at https://github.com/zoom/rtms.